Depending on the cloud platform, `workspace_id` in the Anthropic Terraform provider means one of two things. With Claude Platform on AWS or Claude Models on Google Cloud (Anthropic managed), it's mandatory and carries a workspace ID like `wrkspc_01AbCdEf23GhIj`. With Claude Managed Agents on Amazon Bedrock, it's optional and refers to an Amazon Bedrock project, either `default` or an ID beginning with `proj_`. Leaving it out on Bedrock selects `default`.

```hcl
# platform = "aws" or "google_cloud" (required)
workspace_id = "wrkspc_01AbCdEf23GhIj"

# platform = "bedrock" (optional)
workspace_id = "proj_01AbCdEf23GhIj"
```